**Q: My runner is registered. How do I send a Claude Code session to our own infrastructure, and will any of my repos do for a test? The host has an SSH key.**

A: Start a session at claude.ai/code and choose your environment in the environment picker. Self-hosted environments (public beta, Team and Enterprise plans) are listed there alongside the Anthropic-hosted ones.

Not every repository will work for a first test. Pick either a public repository or one that the runner host can already clone by its HTTPS URL without being prompted for credentials. An SSH key by itself isn't enough, since the runner clones the repository's `https://` URL; cloning over SSH requires rewriting git URLs.